A publisher of industrial equipment manuals translates very long documents overnight with Claude Haiku 5.5. Some translations run past 128K tokens, the output limit of the synchronous Messages API, so the developer wrote a script that splits each manual and stitches the results back together.

The Message Batches API offers a higher ceiling in beta. There, Claude Haiku 5.5 supports up to 300K output tokens when the request carries this beta header:

```
output-300k-2026-03-24
```

Both conditions apply: the work goes through the Message Batches API, and the header is present. A translation between 128K and 300K tokens then fits within the limit.

The same header works for Claude Opus 5.5, Claude Opus 5, Claude Sonnet 5.5, Claude Sonnet 5, Claude Opus 4.8, Claude Opus 4.7, Claude Opus 4.6 and Claude Sonnet 4.6.